**What a successful Covered Model request proves**

When a request from a Legacy zero data retention (Legacy ZDR) workspace in an internal use organization reaches a supported Covered Model and succeeds, the organization has its exemption. Covered Models require data retention, so the same request fails with a data retention error when no exemption is in place. Model choice matters for this test, since an unsupported model produces an identical failure. This is how a company approved through the Enterprise Frontier Safeguards (EFS, in beta) application confirms its data retention exemption.